**I'd like my Agent SDK agent to do git pushes, but I really don't want to mess with certificates or have a token sitting in its container. Is there a cleaner design?**

Yes, expose git through an MCP server or custom tool. The agent calls the tool, and the tool routes the request to a service running outside the agent's security boundary, where a proxy injects the credentials.

For git, an MCP server could accept the agent's commands and forward them to a git proxy on the host. That proxy adds authentication and then contacts the remote repository. Because the external service makes the authenticated request directly, no TLS interception is involved. The agent sees only the tool interface and never the underlying credentials. The same design works for Claude Code deployments.